**Planning memo: estimating engineering work for Claude API tools**

To: the platform team, before sizing the warehouse assistant

The effort behind a tool, an operation that Claude can ask to have run, depends mostly on who executes it. Claude Platform has three approaches. Our code does the executing in two of them, and Anthropic does it in the third.

| Feature request | Approach | Who executes | What we build |
| --- | --- | --- | --- |
| Check stock in our inventory service; apply our reorder rules | User-defined client tool | We do | Schema, implementation, agentic loop |
| Run shell commands; edit configuration files | Anthropic-schema client tools (`bash`, `text_editor`) | We do | Execution and loop; Anthropic publishes the schema |
| Look up suppliers online; read a supplier page; run calculations in a sandbox | Server-executed tools (`web_search`, `web_fetch`, `code_execution`) | Anthropic | Enable the tool and read the results |

The first row is the largest item. Custom business logic, internal APIs and proprietary data belong in user-defined tools, and for those we own the agentic loop: receive a `tool_use` block, run the operation, reply with a `tool_result` block, and repeat while `stop_reason` is `"tool_use"`.

The second row is easy to underestimate. Anthropic wrote the schemas for standard development operations, a group that also covers desktop control (`computer`) and browser control (`browser`). Because these schemas are trained-in, Claude calls them reliably, more so than a custom equivalent. The commands and edits still run in our application, so budget for that code.

In the third row we consume output that Anthropic produced and never construct a `tool_result` for it. Leave some time for handling a paused turn, and for turns that also call one of our client tools.